Reading his proxy's logs, Lukas sees every `pip install` and `git clone` that his Claude Code agent ran. A small Node.js script the agent executed also fetched data from an API, yet no entry for it appears.

The cause is that honoring `HTTP_PROXY` and `HTTPS_PROXY` is up to each program. Most tools an agent uses, including curl, pip, npm, and git, respect the variables. Some skip them and open a direct connection. Node.js `fetch()` is one example: by default it ignores both.

On Node 24 or later, Lukas can turn on support with one more environment variable:

```bash
export NODE_USE_ENV_PROXY=1
```

For other programs that disregard the proxy variables, Claude Code and Agent SDK deployments can use proxychains to intercept network calls, or iptables rules that redirect outbound traffic to a transparent proxy, meaning one that captures traffic at the network level without client configuration.